**`user.custom_tool_result` is not proof of approval**

`user.custom_tool_result` carries a custom tool's result in Claude Managed Agents (beta, header `managed-agents-2026-04-01`). With async tools, where the agent calls tools from scripts, don't treat such a result as proof that someone approved a step. A script can send the result itself. In any environment, it needs a call that can use a credential that the API accepts for `user.custom_tool_result`. In a self-hosted sandbox, any code able to use the worker's credential can send the result too.